Deleting a Claude chat about bank accounts doesn't remove an artifact published from it, which has to be deleted separately and may contain account data. Before publishing one, Claude asks the user. Sharing the chat by link exposes figures as well, because viewers see both sides of the conversation, numbers from the accounts included, and possibly a chart or artifact made by Claude. Both points apply to chats that used accounts linked through Personal Finance, a US-only beta for Pro, Max, and Ultra plans.